**Logging rule for Claude connector file transfers**

The logging rule for MCP servers that transfer files with Claude names five kinds of data that stay out of logs, traces, and error reports: target URLs, target headers, form fields, inline file data, and an upload's `requestState`. A target is the object in the server's response that says where Claude sends or gets one file. The rule applies to servers that use the experimental `io.modelcontextprotocol/files` extension, for upload targets and download targets. A target URL that carries its own authorization is usable by anyone who has it until it expires.